**Scripting a team's Claude Tag setup**

Owen administers Claude Tag for a software company and handles setup chores with PHP scripts. His project is pinned to a mid-December release of the SDK. It can work with repositories marked read-only, but he finds nothing for making a new grouping, changing its name, or handling its credentials and domains.

The resource he needs is Claude Tag Bundles, and the Anthropic PHP SDK gained support for it in steps:

- Version 1.21.0 (2026-12-14) added read-only repositories to Claude Tag Bundles.
- Version 1.25.0 (2026-12-22) added support for creating and renaming Claude Tag Bundles.
- Version 1.25.0 also added support for Claude Tag Bundle credentials and domains.

A pin at 1.21.0 covers the read-only repositories. For creating, renaming, credentials and domains, Owen upgrades to 1.25.0 or later.